An internal audit director named Farid hears that the finance department may let AI carry out some of its routine work. His question is simple: who will be able to see what the AI did, and where does a person step in?

For BlackLine, the Claude Marketplace listing answers under the heading "Govern AI with confidence." According to the listing, teams maintain visibility, oversight and control over AI-driven activities. It names two means of doing so: built-in governance and human-in-the-loop processes, meaning processes in which people take part. BlackLine says these support trust and accountability.

Farid's first question maps to visibility and oversight, and his second maps to control and the human-in-the-loop processes. Since this is BlackLine's own account of its Claude-powered finance and accounting platform, he can note it as the vendor's position when he prepares his review.